**Productivity reporting ideas for Claude Code data**

*Data analyst, newly handed an Admin API key and told to "report on Claude Code productivity." What do organizations typically produce?*

Three kinds of productivity report are common with the Claude Code Analytics API:

- **Executive dashboards:** high-level views of Claude Code's impact on development velocity.
- **Developer productivity analysis:** individual and team metrics tracked over time.
- **AI tool comparison:** exported metrics for comparing Claude Code with other AI coding tools such as Copilot and Cursor.

The raw material is in each record's `core_metrics`: `num_sessions`, `lines_of_code`, `commits_by_claude_code`, and `pull_requests_by_claude_code`. A request returns one UTC day, so a trend line comes from collecting consecutive days. The API reports Claude Code usage on the Claude API only, which means figures for the other tools come from elsewhere.